An agency builds client portals in whatever language each customer already runs. Its "summarize this contract" feature needs text out of a PDF before calling the Claude API, and the lead developer is tired of picking a parser anew for every project.

Anthropic's legal summarization example uses `pypdf` in Python and names a counterpart for seven other languages:

| Language | PDF library |
| --- | --- |
| C# | `PdfPig` |
| Go | `github.com/ledongthuc/pdf` |
| Java | `org.apache.pdfbox:pdfbox` |
| PHP | `smalot/pdfparser` |
| Ruby | `pdf-reader` |
| Rust | `pdf-extract` |
| TypeScript | `pdf-parse` |

The job is the same in each: the library extracts the PDF's contents as text, and the code then removes page numbers and extra whitespace before the text goes into the prompt for a model such as Claude Opus 5.6. A TypeScript portal would take `pdf-parse`, and a C# one `PdfPig`.